**Changing an agent's prompt without a read first**

A provisioning script can push a new system prompt to a Claude Managed Agents agent in one request, skipping the round trip that fetches the current version number. The Python SDK form is `client.beta.agents.update(agent.id, system=..., betas=BETAS)`, where `BETAS` is `["managed-agents-2026-04-01"]`. The change is applied with no precondition, and the server assigns the next version. This works because the `version` argument is an optional concurrency key and not a required field. Where several writers share the agent, pass it so that conflicts are detected.